Echoed assistant content, `tool_result` blocks, and unchanged `tools` are not always the whole follow-up when a server tool is waiting behind your client tools in the Claude Messages API. Two situations add one more field each. A waiting call that appears as an `mcp_tool_use` block calls for the same `mcp_servers` as before. A response that came with a code execution container calls for sending back the ID found in its `container` field.